The Claude Security plugin for Claude Code uses whichever models are available in the user's Claude Code account. It therefore doesn't necessarily run on the same model as hosted Claude Security, the vulnerability scanner in beta on Enterprise plans, whose scans are powered by a Claude Mythos model. The plugin is a separate feature, although it is based on the same technology.